The `version` key of a Skill entry in the Claude Messages API `container` selects which version of a custom Agent Skill runs. Give it the `id` of the object returned by the Python SDK's `client.skills.versions.create` (`new_version` below) for that exact version, or `"latest"` for the newest. Skills require the code execution tool, so the request lists it too.

```python
response = client.messages.create(
    model="claude-opus-5-6",
    max_tokens=4096,
    container={
        "skills": [
            {
                "type": "custom",
                "skill_id": "skill_01AbCdEfGhIjKlMnOpQrStUv",
                "version": new_version.id,
            }
        ]
    },
    messages=[{"role": "user", "content": "Use updated Skill"}],
    tools=[{"type": "code_execution_20250825", "name": "code_execution"}],
)
```